The 30-day retention setting is what an organization admin turns on for the Claude workspace that serves end customers (your company's customers) who aren't eligible for zero data retention (ZDR). It comes with a warning about protected health information (PHI): when your Business Associate Agreement (BAA) covers PHI only under ZDR, keep PHI out of any workspace with 30-day retention. For PHI on a model that requires 30-day retention, ask your account team about a separate HIPAA-ready organization, and send no PHI before they confirm it's ready.